A community college's lone sysadmin has erased the keys of a breached link between Claude and the course-scheduling server. He'd like to keep the same folder and environment file for the replacement and not start over.

Keeping `.env` is allowed when replacing a compromised MCP tunnel in Claude Enterprise on Docker Compose, except when the old tunnel's banner said "This is a beta tunnel," which calls for a new directory. Once the Owner has created the new tunnel, and before installing, he changes `TUNNEL_ID` and `TUNNEL_DOMAIN` in `.env` to the new tunnel's ID and domain. Then, in that directory, he runs this command in place of the setup's commands for preparing the deployment directory:

```bash
sudo install -d -m 0700 -o 65532 -g 65532 data
```

The Docker Compose setup continues from there with new tokens and a new certificate authority (CA).